`$client->beta->sessions->events->send()` is the method in Anthropic's PHP SDK that posts events to a Claude Managed Agents session (beta namespace). Its first argument is the session ID. The named argument `events:` takes an array of event objects. A user message is an event of type `user.message` whose `content` is a list of blocks:

```php
$client->beta->sessions->events->send(
    $session->id,
    events: [
        [
            'type' => 'user.message',
            'content' => [['type' => 'text', 'text' => 'Review the auth module']],
        ],
    ],
);
```